Every question sent to a factory's maintenance assistant includes the same 500,000-token set of equipment manuals. Running on Claude Fable 5.2 at its base input price of $8 per million tokens (MTok), that repeated material costs $4 per question, and the developer has started trimming manuals by hand to save money.

Prompt caching addresses the repetition: the content is written to a cache and later read back at a lower price. On Claude Fable 5.2 the rates are:

| Operation | Price | For 500,000 tokens |
| :-- | :-- | :-- |
| 5-minute cache write | $10 / MTok | $5 |
| 1-hour cache write | $16 / MTok | $8 |
| Cache read | $0.20 / MTok | $0.10 |

Writes cost more than ordinary input, while a read on this model is 2.5% of the base input price. One 5-minute write followed by one read totals $5.10, compared with $8 for sending the manuals uncached twice.